Java code that chained a key and a token onto one Claude API client builder got both sent under Anthropic SDK v2. After upgrading to v3 (API version `2026-10-21`), remove one of them:

```java
AnthropicClient client = AnthropicOkHttpClient.builder()
    .apiKey(apiKey)
    .build();
```

Any two real values among `apiKey`, `authToken` and `configurationProvider` conflict, whether the builder belongs to `AnthropicOkHttpClient`, `AnthropicOkHttpClientAsync` or `AnthropicBackend`. A `null` or empty `Optional` is not counted. If a conflict remains, the failure comes from `build()` as an `IllegalStateException` naming the two credentials.